`req_018EeWyXxfu5pfWkrYcMdjWG` shows the form of a Claude API request ID, the value to include when you contact Anthropic support about a specific request. Every response carries a unique one in its `request-id` header, and error response bodies repeat it in a `request_id` field. Claude Platform on AWS returns two IDs and ranks `request-id` as the secondary one, but it remains the ID that Anthropic support tickets call for.